How much is one more fixed bug worth? The maintainer of a library-lending app faces that question because her patch-writing agent on Claude Sonnet 5.5 leaves some tickets unsolved, and each leftover ticket goes to a human engineer.

Switching to Claude Opus 5.5 is one option, and Anthropic measured the trade on a 478-problem SWE-bench Pro subset with both models at their default effort, the setting that exchanges cost for intelligence. Claude Opus 5.5 at `medium` solved about 5 percentage points more tasks than Claude Sonnet 5.5 at `high`, for about twice the cost. At that setting Opus 5.5 also did slightly more work per task than Sonnet 5.5.

Scores on this subset are not comparable to the public leaderboard. She can weigh roughly double the model spend against the engineer hours that the extra fixes would free, then confirm the gap on her own tickets.